Most common pain points is the section of a Claude Enterprise smart report that shows what got in the way while a team used Claude, organized by category. Example categories are a connector that wasn't set up, output that didn't match the ask, approval or sign-in gating, tool failures, and rework loops. Clicking into a category brings up more information about it.